**How to create and schedule a survey in Claude (Enterprise, beta)**

Surveys put short questions in front of your users inside Claude. They are a beta feature of Enterprise plans and are unavailable during the beta to organizations using customer-managed encryption keys (CMEK). To build one:

1. Go to **Analytics > Surveys** and click **New survey** in the upper right corner.
2. Give the survey a name. Only your side sees it; the name is internal and is never shown to users, so a working label such as "Q3 support team check-in" is fine.
3. Pick a start date and an end date. The survey runs for that window and closes on its own when the window ends. If you have enough answers sooner, you can close it early from its results page.
4. Choose the audience. It can be all members, or one or more groups. To hear from a particular department or team, select the group that matches it. Clicking **Manage groups** opens your organization's group settings.
5. Decide where the survey appears: Cowork, Chat, or both.
6. Review the questions, adding or removing any before the survey goes live.
7. Look over the preview and the estimated reach panel. The panel reports three figures: the number of users in your selected audience, how many of them are active in Cowork or chat, and the number of responses you can expect.
8. Schedule the survey, or save it as a draft if it isn't ready.